Splitting a story, task or bug in the Canopy project management app into smaller pieces produces items that are ticked off like checkboxes and count toward the parent's progress. Those pieces cannot be split further into pieces of their own. The issue type for them is the subtask, as defined in the Canopy build plan (`prompts/canopy/BUILD_PLAN.md`) in Anthropic's archived riv2025-long-horizon-coding-agent-demo repository.